**Q: One endpoint of our Claude app returns a category label and another writes customer emails. Can both share a grading method in the eval?**

They call for different ones. For each input, the eval has to turn the app's output into a score or a pass/fail, and the method should match the output's shape. The deciding question is whether the output space is constrained or open-ended.

A label from a closed set is constrained, so a programmatic check (code that compares it with the expected label) measures the answer rather than the phrasing. An email is free-form prose with many valid phrasings, where a programmatic check is brittle. Use a judge there, for example a pairwise blind comparison, in which the judge reads the input and two candidate outputs and picks the better one.